**Claude Tag and messages from apps, bots and workflows in Slack Connect**

Claude Tag gives no reply to a message that another app, a bot or a Slack workflow posts in a Slack Connect channel (a channel shared with another company). Including `@Claude` in the automated message doesn't change that. The message is still read as context, however, so when a person replies to it and mentions `@Claude`, Claude answers that person, provided Claude is turned on for Slack Connect in that channel.